**Q: Users get through our identity provider's login, then Claude Desktop on 3P rejects the callback because of where it came from. How do I find and allow the right host?**

Look in the app log first. When Claude Desktop on third-party (3P) rejects a sign-in callback because of its referrer, the log names the host that it rejected.

Add that hostname to `additionalRedirectReferrerHosts`, a string attribute of the `inferenceIdpOidc` object (since version 2.7032.0). The app accepts the authorization URL's host as the referrer of the callback, and this attribute lists further hostnames to accept besides it. To allow more than one, separate the hostnames with spaces in the same string.